**Enabling fast mode, or requiring a per-session choice, in Claude Code**

A team that wants developers to switch fast mode on themselves in every session uses `fastModePerSessionOptIn`. Someone who wants fast mode turned on from settings, in the sessions where it is available, uses `fastMode`. Claude Code reads both keys from `~/.claude/settings.json`, `.claude/settings.json`, `.claude/settings.local.json`, and the managed settings an organization deploys.